**MCP Go SDK and JSON Schema 2020-12**

The Go SDK for the Model Context Protocol (MCP) had completed an explicit implementation of JSON Schema 2020-12, according to SEP-1613. That proposal, created 2025-10-06 and now Final, established 2020-12 as the default dialect for schemas embedded in MCP messages: tool `inputSchema` and `outputSchema`, and elicitation `requestedSchema`. The Go SDK's status was confirmed by @samthanawalla in the PR #655 discussion. It reflects what the proposal recorded at the time.